**Q: I believe Canopy's search is a plain GET with the search terms passed as a query rather than a posted body. Is that how the plan has it?**

Yes. The endpoint map in the Canopy build plan, part of Anthropic's archived `riv2025-long-horizon-coding-agent-demo` repository, defines `search` as a GET to `/search`. It takes the Zod schema `SearchQuerySchema` as its query and returns `SearchResultSchema`.

```typescript
search:         { method: 'GET',    path: '/search',                query: SearchQuerySchema,   response: SearchResultSchema },
```

`SearchQuerySchema` requires a non-empty string `q` and also accepts an optional `projectId`, a `type` of `'issues'`, `'projects'` or `'all'`, and a `limit` from 1 to 50. `SearchResultSchema` holds an `issues` array, a `projects` array and a `total`.